Claude Academy, which Anthropic built to teach people how to use AI effectively, is expected by the company to change as Claude improves. In its post of August 20, 2026, Anthropic said it anticipates that new opportunities for personalized and interactive learning will emerge as Claude becomes more capable. The company added that it is "excited to partner with our users to shape the future of Claude Academy." The statement about new opportunities was an expectation about the future.